**The Chat and Cowork unified analytics page**

Chat and Cowork unified has a page of its own in the analytics dashboard for Claude Team organizations. It sits under Apps and is available to admins who can view analytics. The page shows daily active users of the new unified Claude experience, which brings chat and Cowork together on web, desktop, and mobile so that members no longer pick one before starting.